An orchard cooperative has budgeted two weeks to build three home-made helpers for its harvest analyst: one to open yield files, one to look up frost forecasts online and one to produce charting scripts.

Claude Managed Agents (beta) already ships these abilities as a pre-built agent toolset, whose tool type is `agent_toolset_20260401`. A single entry in the agent's `tools` field lets it write code, read files, search the web and more. In the Python SDK, with a configured `client`:

```python
agent = client.beta.agents.create(
    name="Harvest Analyst",
    model="claude-opus-5-6",
    tools=[{"type": "agent_toolset_20260401"}],
)
```

The toolset runs under the `always_allow` permission policy unless another is configured. If the cooperative later needs something specific, such as querying its cold-storage inventory, the same `tools` field also accepts MCP tools and custom tools.